A quality engineer suspects that a defect report was written against the wrong part number. The claude-for-manufacturing plugin's consolidated dataset checks this on its `ncrs` tab, where an export of NCRs (nonconformance reports) lands. Each row holds NCR ID, found at, description verbatim, status and customer, and joins on production work order, part and lot. The NCR-to-work-order check runs on this tab and makes two comparisons: the NCR's part against the part the ERP holds for the work order it cites, and the NCR's date against that work order's first recorded output. The `ncr-writeup` and `root-cause-capa` skills use both forms of the data. They still read the raw NCR export to get the record as written, and they read the `ncrs` tab to decide whether its part label can be trusted.